**If I flip the Compliance API switch off, does the Activity Feed get wiped?**

It stays. Turning the **Compliance API** switch off doesn't delete events that Anthropic has already recorded. In an Enterprise Admin Console deployment, Anthropic stores Activity Feed events that happen while the switch is on, so switching it off affects only what comes afterward.

The feed covers events such as Claude sign-ins, role changes, and saves of the Claude Desktop configuration and permission policies. An event can include details such as the email addresses of the people involved and the IP address and user agent of the person who acted. Your organization's audit logs are separate and are stored regardless of the switch.